**Success and failure outcomes of the Zoom token exchange**

Either `{ success: true }` or an HTTP 500 with the error `'Token exchange failed'` ends the exchange step in the In-Client OAuth example of the partner-built Zoom plugin (Anthropic's `knowledge-work-plugins` repository). Before reporting success, the backend saves `access_token`, `refresh_token` and an `expires_at` computed as `Date.now()` plus `expires_in * 1000`, then removes the PKCE data:

```javascript
delete req.session.codeVerifier;
delete req.session.state;
```

The example advises secure storage in a session, Redis or a database, and its own code uses the server session, in `req.session.tokens`.